# Questions and Answers: Managed Agents Event Details on Amazon Bedrock

The answers below concern events returned by the beta List Events endpoint for Managed Agents sessions on Amazon Bedrock.

**What does a listed `user.message` contain?**
It carries a unique `id` with the prefix `sevt_`, a `content` array and a `sent_by` field. The array's blocks may be text, image, document or redacted blocks.

**Can I always tell who sent a message?**
No. `sent_by` identifies the caller that sent the event, but its value is null whenever no sender was recorded.

**Why does my message lack a timestamp?**
A `user.message` gets `processed_at` once the agent has finished processing it, and the field is left out while the event waits in the queue. The same omission applies to queued `user.interrupt`, `user.tool_confirmation` and `user.custom_tool_result` events.

**Which event types begin with `span.`?**
There are five. `span.model_request_start` and `span.model_request_end` relate to model requests. `span.outcome_evaluation_start`, `span.outcome_evaluation_ongoing` and `span.outcome_evaluation_end` relate to outcome evaluation.

**Do the outcome span types mean that I can define outcomes on Bedrock?**
They do not. An outcome describes what the agent should produce and is defined with a `user.define_outcome` event, but Amazon Bedrock has no support for the feature. A request that sends the event is rejected with status 400.

**How does code recognize that rejection?**
Look at `error.details.error_code`, which equals `feature_unsupported_on_platform` when the error includes details. An error without details offers no such code, so read the field defensively.